**Q: What does Anthropic's deal-screening skill measure a deal against, and who decides the thresholds?**

Step 2 of the deal-screening skill in anthropics/financial-services uses a table whose columns are Criterion, Target, Actual and Pass/Fail. It has ten rows: revenue range, EBITDA range, EBITDA margin, growth profile, sector fit, geography, deal size / EV (enterprise value), valuation (x EBITDA), customer concentration and management continuity. The skill ships this table with the cells empty, so no thresholds are built in. The targets come from the fund's own investment criteria, and the skill tells Claude to ask the user for them if they are not known.